**Q: Where do ANPR and RFI comment deadlines end up? Gap tracker?**

They go to the comment tracker, not the gap tracker. The reg-feed-watcher skill in Anthropic's claude-for-legal regulatory-legal plugin logs the comment deadline of an ANPR (Advance Notice of Proposed Rulemaking) or RFI (Request for Information) to `~/.claude/plugins/config/claude-for-legal/regulatory-legal/comment-tracker.yaml`. Each entry is marked `item_type: ANPR` or `item_type: RFI`, which lets the downstream tracker tell these items apart from compliance gaps. Deciding whether to comment is not a compliance gap. The plugin's `gap-surfacer` skill uses the `comment-decision` `gap_type` for such items, or it declines to ingest them if your team routes them separately.